**Moving a plugin marketplace without uninstalling plugins**

A newspaper's tools team is relocating its internal plugin marketplace to a new source. The administrator doesn't want reporters to lose their installed plugins when he edits Claude Desktop's managed configuration.

Claude Desktop v3.6556.1 (2026-10-22) changed `allowedPluginMarketplaces`, the key that lists permitted marketplaces. Moving an entry to a new source began keeping its installed plugins when the new entry's `expectedName` is the old marketplace's name. The timing matters, because `expectedName` must be set in the same change. He therefore edits the source and sets `expectedName` to the old name in one update, not in two.

One group isn't covered. Plugins that the marketplace takes from another repository are still uninstalled, so he lists those beforehand and tells the reporters who use them.